Settling on a model and an effort level when a Claude Code session begins, and running `/compact` at natural breaks between tasks instead of partway through one, reduces the number of changes made mid-task. Model switches, effort changes on most models and compacting the conversation can each make the next request miss the prompt cache, so avoiding them during a task produces a higher cache hit rate.